**The `models:` block with an `anthropicAws` upstream**

The `models:` block in the Claude apps gateway's `gateway.yaml` is unnecessary for most built-in models on an `anthropicAws` upstream, because Claude Platform on AWS resolves first-party model IDs. Opus 5.6 and Sonnet 5.6 are different: offering either one requires adding the block. In each entry, the `upstream_model` map must set its `anthropicAws` key to the model's first-party ID. The provider itself requires Claude Code v2.1.198 or later.